**I'm storing Compliance API security posture results over time. Which field should I key controls on, and can I parse the value strings?**

Key on `id`. In the response of `GET /v1/compliance/organizations/{organization_id}/security_posture`, a control's `id` is the same for every organization and never changes. The `display_name` is the control's English name for display.

Avoid parsing `current_value` (the value read for the control) or `desired_state` (the recommended value). Both are display text whose wording can change.

Either can be null. `desired_state` is null when there is no recommended value for the organization. `current_value` is null on a manual control (one that only a person can check), while the control's `status` is `not_evaluated`, and while `status` is `not_applicable` because the control applies only when another setting has a certain value.